# Worked example: which plugin availability does each member get?

An Owner of a Claude Enterprise organization manages a plugin for claude.ai and Cowork. Only the design team should receive it automatically, and the sales team may install it if they want to. Enterprise plans allow this because a user group can have its own availability for a plugin, which Team plans don't offer.

**Setup.** The Owner opens the **Inventory** tab of **Plugins & skills** in **Organization settings** (the **Plugins** page in the other layout) and opens the menu at the end of the plugin's row. **Default access**, the organization-wide availability, is **Not available**. Through **Group access…**, the Owner picks each group and its availability:

* Design: **Installed by default**
* Sales: **Available to install**
* Interns: **Not available**

**Two rules decide the result.** A group's setting replaces the organization-wide setting for that group's members. When a member's groups disagree, the most permissive setting applies, ranked **Required**, **Installed by default**, **Available to install**, **Not available**.

| Member | Groups | Result |
| :- | :- | :- |
| Ana | Design | **Installed by default** |
| Ben | Sales | **Available to install** |
| Chidi | Design, Sales | **Installed by default** |
| Dana | Sales, Interns | **Available to install** |
| Eli | None of these | **Not available** |

Ana gets the plugin although it's **Not available** organization-wide. A group could be set to **Required** in the same situation.

**A later change.** Suppose the Owner switches **Default access** to **Required**. Eli now gets the plugin. A member who is only in Interns still doesn't, because the group's setting wins even when it is stricter than the organization's.